**A report column that stays empty**

Farid, a data analyst at a consultancy, is asked for a list of documents that staff exported from Claude last month, with titles and file names. He pulls the records and finds neither.

Nothing is broken. In the Compliance API activity feed, `claude_artifact_exported` identifies the exported artifact by its tagged ID, in the `claude_artifact_id` field. The artifact's title, the file name and the contents are not recorded in this activity.

```
GET /v1/compliance/activities?activity_types[]=claude_artifact_exported
```

Farid drops the title and file name columns from the report and groups rows by `claude_artifact_id` instead, which still shows which artifacts were exported. He adds a note that one export can record more than one activity.